Answering a pending tool ask triggers no model request in a Claude Managed Agents session where another thread has already paused at the budget cap. A client holding a custom tool result or an approval decision should send it as usual, with no special handling for the budget. In this mixed state, with one thread waiting on the client and one stopped for cost, the session does not report `budget_reached`; its session-level `stop_reason` is `requires_action`.